**Lecture notes: two separate questions to ask of a Claude chatbot**

People who try a chatbot built on the Claude API tend to judge two things at once: whether it does what they asked, and whether it begins answering promptly. These have different vocabularies.

*Does it act like an assistant?* The term here is reinforcement learning from human feedback (RLHF), a technique for training a pretrained language model to behave consistently with human preferences. It works in two parts:

1. Humans rank a set of two or more example texts.
2. Reinforcement learning encourages the model to favor outputs that resemble the higher-ranked texts.

The goals can include following instructions more effectively or acting more like a chatbot. Claude was trained with RLHF to be a more helpful assistant. Students who want the details can read Anthropic's paper on RLHF at https://arxiv.org/abs/2204.05862.

*Does it start quickly?* The term here is time to first token (TTFT), a performance metric. It is the time between the model receiving a prompt and the model generating the first token of its output, a token being the smallest unit that a language model handles. The metric is particularly relevant to chatbots, interactive applications, and real-time systems, where users expect quick initial feedback. When TTFT is lower, the model can begin its response sooner, and the experience feels more seamless and engaging. Four factors can influence it: the size of the model, hardware capabilities, network conditions, and how complex the prompt is.

*In-class exercise.* Sort two complaints. "I waited a long time before the first word appeared" concerns TTFT. "It ignored my instruction" concerns the kind of behavior that RLHF can aim to improve, and TTFT does not measure it.